**A label that Claude actually reads**

Henrik builds a garden-advice agent and is filling in the call that creates storage for each gardener's notes. He types "test 3, Henrik's version" into the explanatory field, assuming that only his teammates will ever see it.

That text has another reader. In Claude Managed Agents, a memory store is a container of text files that persists across sessions, and its `description` is rendered into the agent's system prompt whenever the store is attached. The field should therefore tell Claude what the store is for.

Henrik rewrites the call in the Anthropic Python SDK:

```python
from anthropic import Anthropic

client = Anthropic()
store = client.beta.memory_stores.create(
    name="Gardener Preferences",
    description=(
        "Notes for a single gardener: soil type, sunlight, "
        "favorite plants, and plants to avoid."
    ),
)
```

Every session with this store attached now carries that sentence in its system prompt. Memory stores are part of the public beta, and the API may change before general availability.